**My polling job lists Safety Cases, but there's no conversation text in them. What am I missing?** Each one has `policy_categories` and some `msg_` IDs, and that's about it.

The Safety Case points to the content instead of holding it. Its `transcripts` field lists the flagged messages, and each entry carries an `item_id`:

```json
"transcripts": [
  {
    "item_id": "msg_01XFDUDYJgAACzvnptvVoYEL",
    "user_profile_id": null
  }
]
```

Investigating means going through that list and reading each message by its `item_id`, which returns the stored content and the sender that Anthropic recorded. In the Python SDK, the call is `client.beta.compliance.review.items.retrieve(...)` with the `item_id` as its argument. These reads belong to the Safety Cases API, a beta part of the Compliance API. Messages expire, so fetch and save them as soon as the Safety Case arrives.